**How a client cancels a request in stateless MCP**

SEP-2575, "Make MCP Stateless", is a Final Standards Track proposal for the Model Context Protocol (MCP), created on 2025-06-18. It records the design as accepted, and later protocol changes are reflected only in the current specification. Among other things, it defines cancellation of an in-flight request, and the signal differs between the two transports.

Over HTTP, a response may arrive as a server-sent events (SSE) stream, and every request gets a response stream of its own. The client cancels by closing that stream, and the server MUST read the close as cancellation. No doubt can arise about which request is meant, since the stream belonged to exactly one.

STDIO works differently because all traffic shares one channel, leaving nothing per-request to close. A client there MUST send a `notifications/cancelled` notification that references the ID of the request it is abandoning.

The server's duties after cancellation are the same on both transports, but they come in two strengths. Stopping the work is a SHOULD: the server ends it as soon as practical. Silence is absolute: the server MUST NOT send any further messages for the cancelled request.

One older feature could not survive this rule. Resumable SSE streams let a client reconnect with `Last-Event-ID`, but a dropped connection now implicitly cancels the request. Resumption would also oblige the server to keep per-request state across connection failures, which contradicts the stateless-by-default approach. SEP-2575 therefore removes resumable streams.